A developer who wants to add SMS, voice, email or AI agent features to an application using Twilio first has to identify which Twilio API fits the job. One way to do that from within Claude or Claude Code is the Twilio plugin on the Claude marketplace. Its listing says that it brings Twilio's documentation and API specifications into those two products and helps locate the right API for SMS, voice AI agents, email and OTP (one-time passcode) verification.